A developer whose agent needs a third-party API key has two sound options in Claude Managed Agents (beta): store it as a vault credential, which Anthropic injects outside the sandbox, or keep it in the application and expose the call as a custom tool. Typing the key into the system prompt is not a third option, and neither is sending it in a user message. Keys supplied in either way persist in the session's event history.